Three values together confirm that a developer completed in-app Google sign-in in Claude Code: `signed in`, the host `accounts.google.com`, and the developer's own Google account. An Enterprise Admin Console administrator who entered values in **Google OAuth scopes** should check that both `openid` and `email` are among them, because with that field filled in, those two scopes are the condition for displaying the account. The developer finds these values by running `/status` and reading the row labeled **Google Cloud sign-in**.